**How the plan-payroll recap is delivered**

The plan-payroll skill belongs to Anthropic's Small Business plugin, published in the GitHub repository anthropics/knowledge-work-plugins. It chains three other skills (cash-flow-snapshot, invoice-chase and payroll-prep) and finishes with Step 4, a single recap of the cash verdict, the reminders sent, the projected position and the staged run.

The format of that recap is the owner's choice. The skill tells Claude to read the `Output preference` stored in the `## Business context` block, a rule that comes from the shared style guide `shared/artifact-style.md`, and never to default to a markdown file.

The default is a visual artifact, meaning an HTML page in the house style. The cash verdict sits in the lead stat tile, the reminders sent and their projected collections are set in tabular-nums, and the staged run's totals appear with a pill on any flag left open. Projected cash carries the label projected. An owner whose preference is "best for skill" gets this artifact too, because the output is one screen that answers "can I make payroll."

Four other preferences carry the same content in a different form. The docx and md preferences produce a DOCX or markdown file. The notion preference produces a Notion page created through the connector, at a named destination and never overwriting. The canva preference produces a Canva Doc created through the Canva connector, a new design each run, named with the date, in which tables become lists. When Notion or Canva is not connected, the skill falls back to the visual artifact and has Claude say that this is the reason.

Whatever the format, no output of the chain may reproduce anyone's SSN, date of birth, home address or bank number, a rule the skill ties to the plugin's `shared/personal-data.md`.